An update to a litigation matter may mention an order, a filing or a piece of correspondence, and a path to that document can be linked to the record. Claude is told to ask whether such a path exists, without pressing the user, and the step is optional. In Anthropic's anthropics/claude-for-legal repository, this question is called the seed doc prompt, and it is part of the litigation-legal plugin's `/matter-update` skill.